When laying out a Claude plugin, a developer puts skills, the MCP connector file, and the README at the top level of the plugin folder, not inside `.claude-plugin/`. Exactly one file belongs in that subfolder: the manifest, `plugin.json`, which names and describes the plugin. For a plugin called `expense-reports` with a skill called `file-expense`, the skill and the manifest have these locations:

```text
expense-reports/skills/file-expense/SKILL.md
expense-reports/.claude-plugin/plugin.json
```